Campfire is an accounting software provider that, according to Anthropic's November 3, 2025 article "Building AI agents for startups," was using Claude to help accounting teams finish their monthly close sooner. The work ran through Ember AI, Campfire's chat interface. Anthropic reported 3 days cut from the close timeline, 90% less time spent on bank reconciliation and 50% faster reporting.